The grades 6–8 English language arts arc in Anthropic's `k12-lesson-plan-creation` skill has students annotate during Close Reading with an assigned analytical lens, such as claim development, craft moves or evidence for the central idea, and then compare annotations with a partner. Structured Discussion starts with Think-Write-Pair-Share and leads into a whole-class discussion that moves from literal comprehension to analysis. A fishbowl or Socratic Seminar is used for grade 8 or strong groups. The debrief covers discussion quality, not just content.